**Counting "Hello, world" from the shell through aiplatform.googleapis.com**

To find out from a terminal how many input tokens a single user message takes for `claude-opus-5-5`, set `ANTHROPIC_VERTEX_PROJECT_ID` to the project ID and run the following command. Only two headers appear, because the version `2026-10-21` is given inside the JSON.

```bash
curl https://aiplatform.googleapis.com/v1/projects/$ANTHROPIC_VERTEX_PROJECT_ID/locations/global/publishers/anthropic/models/count-tokens:rawPredict \
    -H 'Content-Type: application/json' \
    -H "Authorization: Bearer $(gcloud auth application-default print-access-token)" \
    -d '{
          "anthropic_version": "2026-10-21",
          "model": "claude-opus-5-5",
          "messages": [{"content": "Hello, world", "role": "user"}]
        }'
```

This is how the Claude Token Count API is called on the route named Google Cloud (Google managed).